Choosing axes for a 2x2 chart of competitors can start from familiar contrasts: low cost and basic against premium and full-featured, simple and limited against complex and flexible, self-serve against sales-led, doing one thing well against doing many things, or a new approach against a proven track record. The `/competitive-brief` skill in the marketing plugin of Anthropic's knowledge-work-plugins repository lists these for its Positioning Map as Price vs. Capability, Ease of Use vs. Power, SMB Focus vs. Enterprise Focus, Point Solution vs. Platform, and Innovative vs. Established.